A developer of a chart-digitizing tool told the Claude API to refuse pictures rather than shrink them, by putting `"transformations": { "oversized_image": "error" }` on his image blocks. Now some requests fail, and he wants to know what size to retry with.

The Messages API gives the answer in the rejection. When a marked image would be resized, the response is a 400 `invalid_request_error` that states the image's dimensions and the biggest dimensions that fit. For a 1920×1080 chart sent to a standard-tier model, it reads:

```text
messages.0.content.0: image dimensions 1920x1080 exceed the maximum image size of a model named on this request and would be downsized to 1456x819; scale the image to at most 1456x819 or set the image's oversized_image setting to "downsize"
```

He scales the chart to 1456×819 and resends. The target keeps the chart's aspect ratio and is the largest size accepted by every model the request names.